**"Can't tell" as a latency result**

"Can't tell" is the report for a latency difference that cannot be separated from noise in an eval hill-climb on a Claude-powered app. It is stated as such, not presented as a win or a loss. A difference that deserves trust is measured under controlled conditions: the configurations are interleaved, the measuring client and path do not change, and timed runs use a fixed concurrency instead of the maximum the runner can reach.